**To confirm SharedArrayBuffer is usable for Zoom HD video, checking that the object exists should be enough, shouldn't it?**

Not quite. The Zoom plugin's HD video resolution guide runs two tests for SharedArrayBuffer (SAB), the browser feature needed for sending 720p:

```javascript
function checkSABSupport() {
  if (typeof SharedArrayBuffer === 'undefined') {
    console.warn('SharedArrayBuffer not available - HD features limited');
    return false;
  }
  
  // Check if cross-origin isolated
  if (!crossOriginIsolated) {
    console.warn('Not cross-origin isolated - SAB may not work');
    return false;
  }
  
  return true;
}
```

The first test is the one you describe: if `typeof SharedArrayBuffer` is `'undefined'`, HD features are limited. The second looks at `crossOriginIsolated`, because SAB may not work on a page that isn't cross-origin isolated. The function returns `true` only when both pass.